A consultant is compiling a table of the connectors that a client's leasing team might add to Claude. One column records the tools that each connector exposes. For the AppFolio entry he expects a long list, with separate items for leasing, maintenance and accounting.

The AppFolio Realm-X page in the Claude marketplace shows just one entry under its Tools heading:

```
chat
```

So the consultant writes `chat` in that column and nothing more. The connector's broader abilities appear in its description instead. The listing says that Claude gets more than API access through the connector, and that it can talk agent-to-agent with Realm-X and handle multi-step processes from prompt to completion. It also describes data analysis, reports and presentations, workflows that run in AppFolio, and actions across leasing, maintenance, accounting, and communications, alongside that single listed tool.